**Why pin `mcp>=1.24` when I'm already installing the Anthropic MCP extra?**

*Writing the Dockerfile for my worker image and I like knowing what each pin is for.*

The pin is there because of a rename. Version 1.24 of the Python `mcp` package changed `streamablehttp_client` to `streamable_http_client`, and code that imports the new name needs that release or a later one. To wrap an MCP server as custom tools in Claude Managed Agents (beta), install both packages:

```bash
pip install "anthropic[mcp]" "mcp>=1.24"
```

Then import the transport under its current name:

```python
from mcp.client.streamable_http import streamable_http_client
```

The script that declares the tools on the agent uses this import, and so does the self-hosted worker that serves them, so the minimum version applies in both environments.